**Q: Our `issuer_url` has an `@` in its path. Do I percent-encode it like the other URLs before upgrading self-hosted Claude Managed Agents from 0.16.0 to 0.20.0?**

No, the issuer is handled differently. On an upgrade from 0.16.0 or earlier, an `@` after the host stops the server from starting, and the fix depends on the setting:

| Where the `@` appears after the host | Fix |
| --- | --- |
| The server's `ANTHROPIC_BASE_URL`, AWS endpoint, or credential profile's `base_url` | Write it as `%40`. |
| An `issuer_url` | Get an address without one from your identity provider. |

Ask your identity provider for the new address before the maintenance window.